The completeness line is one of the items that the clinical-note-extract skill tells Claude to place below its review table of values extracted from a clinical note. It counts the fields requested, the fields populated and the fields left null, and it breaks the nulls down by reason. The skill, part of the healthcare plugin in Anthropic's anthropics/healthcare repository, shows the form with this example:

```
12 requested · 9 populated · 3 null (2 not mentioned, 1 redacted)
```